Asking for the best verbatim, meaning the single strongest customer quote for each theme, is part of the feedback synthesis prompt in Claude Cowork. Given that instruction, Claude picks the strongest line for the theme and links the remaining evidence underneath it. One well-chosen quote does more in a roadmap review than a wall of evidence.